# Design note: the lifetime of a mod that Claude writes in Claude Code

A mod, a Claude Code plugin whose code runs when events happen, is tied to one session when Claude is its author. Its life has four stages.

**First load.** Hot reloading means that the session's mods load when a turn ends and reload after each turn that changes their code. In `auto` and `bypassPermissions` permission modes, Claude Code can switch it on without asking. To get the question, begin in `default` or `acceptEdits` mode, or move to one of them before asking for the session's first mod. Answering **Turn them on** enables hot reloading for the rest of the session, and that choice survives a resume.

**Resume.** Declining is not permanent. After **Not now**, the mods load without asking the next time that session starts. More generally, whatever is already in the session's mods folder can load unprompted on resume, whether interactive or through `claude -p`. Deleting a mod's directory is how you keep it out of a resumed session.

**Cleanup.** Other sessions don't load the mod, and its home is temporary. Claude Code removes the session's mods folder, `~/.claude/dev-mods/` followed by the session's ID, once it is older than `cleanupPeriodDays`.

**A longer life.** Copying the mod's directory to a place of your own, such as `~/mods/git-branch`, preserves it. From there, load it into a session you start by passing its path in your shell:

```bash
claude --plugin-dir ~/mods/git-branch
```

If other people should be able to install the mod, add it to a marketplace.